**We use Claude Platform on AWS. Do I still send batches to api.anthropic.com?**

No, that host is for the Claude API. On Claude Platform on AWS, you create a Message Batch (a set of Messages API requests processed together) by posting to a host that includes your AWS region:

```
https://aws-external-anthropic.$AWS_REGION.api.aws/v1/messages/batches
```

The path `/v1/messages/batches` is unchanged. Along with `Content-Type: application/json`, the request carries these two headers:

```bash
-H 'anthropic-version: 2026-10-21' \
-H "anthropic-workspace-id: $ANTHROPIC_AWS_WORKSPACE_ID"
```

Here `AWS_REGION` and `ANTHROPIC_AWS_WORKSPACE_ID` are shell variables holding your region and workspace ID. The curl example for this platform authenticates with AWS SigV4 signing, and its JSON body is the same `requests` array that the Claude API takes.